**Reading `content` when programmatic tool calling pauses**

The `content` array of a paused Claude API response shows what Claude's code was doing when it called your tool. Programmatic tool calling (code execution tool `code_execution_20260120` or later) lets that code call your tools from a container. The array can hold a `text` block, a `server_tool_use` block named `code_execution` with the script in `input.code`, and a `tool_use` block for your tool. Beside `content` sit `container` and `"stop_reason": "tool_use"`.

```json
{
  "role": "assistant",
  "content": [
    { "type": "text", "text": "I'll query the purchase history and analyze the results." },
    {
      "type": "server_tool_use",
      "id": "srvtoolu_abc123",
      "name": "code_execution",
      "input": { "code": "..." }
    },
    {
      "type": "tool_use",
      "id": "toolu_def456",
      "name": "query_database",
      "input": { "sql": "<sql>" },
      "caller": { "type": "code_execution_20260120", "tool_id": "srvtoolu_abc123" }
    }
  ],
  "container": { "id": "container_xyz789", "expires_at": "2026-01-20T14:30:00Z" },
  "stop_reason": "tool_use"
}
```